A sales rep is practicing in an exercise that opened inside his Claude chat. After typing a long answer, he asks Claude what it thinks of it, and he plans to come back tomorrow to finish.

Both expectations run into how the Claude Academy connector handles exercises. The exercise runs in an interactive card, the in-chat panel that displays Claude Academy content. Whatever he types there isn't saved, so it won't be waiting for him the next day. The card also doesn't send his input to the Claude Academy connector, and it doesn't send it to Claude. Claude therefore hasn't received his answer from the card. If the text matters to him, he should keep his own copy before he leaves.